**Which Claude features carry over between clouds?**

An application that moves among Amazon Bedrock, Google Cloud Vertex AI, Microsoft Foundry, Claude Platform on AWS and the first-party Claude API finds a shared, generally available base on each. That base holds 1M context windows, citations, search results content blocks, token counting, 5m and 1h prompt caching, extended thinking, adaptive thinking and effort, PDF input, tool use, streaming and Messages. It also includes async tools (custom tools only) and the client-implemented memory, bash and text editor tools. Bedrock serves Claude Fable 5.2 and Claude Mythos 5.2 on `bedrock-runtime` only, and token counting for those two is unconfirmed there.